A general counsel has seen checklists where every row is an unexplained tick, and she can't tell whether anyone actually looked. She wants a stated result on each point for a proposed product name. The `/ip-legal:clearance` skill in the ip-legal plugin of Anthropic's claude-for-legal repository sets a format for its knockout check, the review of intrinsic trademark bars such as generic, descriptive or surname. For each category, Claude writes either "no issue identified" or a specific flag with a one-line reason. The skill says: "Don't produce a blank table of passes." It also tells Claude not to rationalize away a clear issue. Its reasoning is that under-calling a conflict is a one-way door, while over-calling is a two-way door, because the attorney can narrow the list in review.